Test runs of a skill take time to finish, and that waiting period can be spent writing the checks the outputs will later be graded against. For every test case, Claude drafts quantitative assertions during the wait and walks the user through them. If the file `evals/evals.json` holds assertions already, the job is instead to look them over and tell the user what they verify. This instruction is Step 2, "While runs are in progress, draft assertions", of the skill-creator skill in Anthropic's claude-plugins-official repository.